Turning on a disabled hookify rule comes down to one replacement in its rule file:

```
old_string: "enabled: false"
new_string: "enabled: true"
```

Swapping the two strings turns a rule off. Claude decides the direction from the state shown in the label of the option that the user picked, opens the file with the Read tool and applies the change with the Edit tool, accounting for both quoted and unquoted values. The hookify plugin's configure command prescribes this procedure for each selected rule.